# Where mcpdo puts secrets when there is no keychain

A store that lives inside one process cannot pass a token from an `mcpdo` command to the separate `mcpdod` daemon. For that reason, mcpdo in MCP Inspector v2 does not fall back to memory on a keychain-less host unless you ask for it by setting `MCP_INSPECTOR_SECRET_STORE=memory`. You see a warning about the store each time you `connect`, while other commands do not repeat it. The automatic choice is a file on disk, left in plaintext when no key is supplied: the shared `secrets.json`.